A warehouse systems programmer has a tool that returns stock records in batches. Whoever calls it cannot tell whether a batch is the last one, or where the next should begin.

The mcp-builder skill's Python MCP Server Implementation Guide, in Anthropic's anthropics/skills repository, shows a list tool that returns paging details beside the data:

```python
response = {
    "total": data["total"],
    "count": len(data["items"]),
    "offset": params.offset,
    "items": data["items"],
    "has_more": data["total"] > params.offset + len(data["items"]),
    "next_offset": params.offset + len(data["items"]) if data["total"] > params.offset + len(data["items"]) else None
}
return json.dumps(response, indent=2)
```

The six keys are `total`, `count`, `offset`, `items`, `has_more` and `next_offset`. `has_more` is true when the total exceeds the offset plus the number of items returned. In that case `next_offset` equals that sum, and otherwise it is `None`. With 50 records, offset 0 and 20 items, `has_more` is true and `next_offset` is 20.